Running a whole tool-use conversation from C# without hand-writing the loop takes one setup call and one await. Put the model, token limit and opening user message in a `MessageCreateParams`, and keep the runnable tools apart from it, because they travel as their own second argument. The setup call is `client.Beta.Messages.ToolRunner`, the Claude API C# SDK's tool runner, which is in beta, and the await is on `RunUntilDoneAsync()`. The sample assumes an `AnthropicClient` named `client` and a `BetaRunnableTool` named `getWeatherTool`.

```csharp
var parameters = new MessageCreateParams
{
    Model = Model.ClaudeOpus5_6,
    MaxTokens = 1024,
    Messages = [new BetaUserMessageParam { Content = "What's the weather in Boston?" }],
};

var runner = client.Beta.Messages.ToolRunner(parameters, [getWeatherTool]);
var result = await runner.RunUntilDoneAsync();
```